**Access tokens are bound to the issuing connection**

The customer access token in Claude Platform OAuth linked billing (beta) is valid for exactly one connection, the one that issued it. A connection is the record joining a customer's Claude organization to one of your user profiles. Once it ends, linking again doesn't revive the old token. A Claude API request that still sends it can fail with 401 `authentication_error` or with 403 `user_profile_billing_not_authorized`. The remedy is to authenticate with the access token of the new connection.